**`skillScanningEnabled` (beta)**

`skillScanningEnabled` is a beta setting for third-party (3P) deployments of Claude Desktop, added in v4.4212.0 (2026-10-29). It runs a security scan on each skill that a user creates or uploads, and the scan happens before the skill can be used. A skill that fails the security scan is blocked.